At an agency that maintains a sprawling e-commerce repository, tech lead Noor sees Claude Code open file after file at the start of a task just to work out how the project is laid out. Her developers have taken to pasting a description of the folders into the chat.

A skill suits this better. In Claude Code, a skill can give Claude domain knowledge so that it doesn't have to explore. Noor could write a "codebase-overview" skill describing the project's architecture, key directories and naming conventions. When Claude invokes the skill, it gets this context immediately instead of spending tokens reading multiple files to understand the structure.

Skills load on demand, only when invoked. The same text placed in CLAUDE.md would be loaded into context at session start, even for unrelated work.